**Strange bug: my `RateLimitError` branch never runs, even when I'm clearly being throttled by the Claude API. The chain starts with `if (error instanceof Anthropic.APIError)`. What am I missing?**

The order is the problem. In the Claude TypeScript SDK (`@anthropic-ai/sdk`), every typed error class extends `Anthropic.APIError`, so a rate limit error is also an instance of `Anthropic.APIError` and your first branch takes it. Check from most specific to least specific, leaving the base class for the end:

```typescript
if (error instanceof Anthropic.RateLimitError) {
  console.error("Rate limited - retry later");
} else if (error instanceof Anthropic.APIError) {
  console.error(`API error ${error.status}:`, error.message);
}
```

The base class carries a typed `status` field, which makes the final branch useful for reporting whatever the earlier checks did not match.